**Q: I'd like a custom GitHub App for Claude Code Action, but I don't really want to download and open that HTML helper. Is there another way that still fills in the permissions for me?**

You can use the manifest file directly instead of the Quick Setup Tool (`create-app.html`). The `anthropics/claude-code-action` repository contains `github-app-manifest.json`, the pre-configured manifest for a custom app.

For a personal app, visit https://github.com/settings/apps/new; for an organization, go to your organization's app settings. Look for the "Create from manifest" option and paste in the JSON content of `github-app-manifest.json`. GitHub shows a preview, and once you click "Create GitHub App" the app is created with all required permissions automatically configured.